**Q: I handle Delaware corporate disputes. What does the breach-of-fiduciary-duty template in Anthropic's litigation-legal plugin say about Delaware and derivative suits?**

The jurisdiction caveat in the claim-chart skill's template covers both. On Delaware, it notes that the framework distinguishes the duty of care and the duty of loyalty, with good faith included under loyalty, and applies the business judgment rule as a presumption. Entire fairness review applies in conflict transactions. On derivative claims, it says that demand futility and derivative standing rules add significant procedural elements. The four baseline elements alone (fiduciary relationship, breach of a fiduciary duty, causation, and damages or equitable unjust enrichment / disgorgement) therefore need adjusting before you map a derivative count.